**Case study: an empty answer that passed**

Consider a team building an eval for a ticket-classification agent on the Claude API. Before paying for the first full pass, they send two control runs through the whole pipeline. One is an oracle: the reference answers, although a variant that should score near 100% serves equally well. The other is a null baseline, which may be empty output, a constant answer or the majority class. The team picks empty output. Such runs take minutes and catch most wiring bugs before those bugs cost a full pass.

The oracle passes. Had it failed, the conclusion would have been that the harness or the grader is broken. The null baseline, however, passes many cases too, and a null that does not fail means the grader is too lenient.

Finding the cause needs no new run, because the harness saved a full trajectory for every (case, rep), a rep being one trial of a case. Each trajectory holds all messages, tool calls, tool results and errors, along with what the grader received and what it returned. The grader's records show it accepting empty strings. Keeping this record is the single highest-leverage habit for a debuggable eval, since it separates facts about the model from bugs in the eval.

The saved messages expose a second defect. The system prompt in them is older than the one in production, because the runner builds its own request instead of using the application's code. A re-implemented call silently measures a different setup, so the runner must go through the app's real entry point. The team switches it over, then diffs the system prompt, tool definitions, model version, sampling parameters and scaffolding against what ships.